**I've used symlinks to sibling plugins for months. Installed the same plugin from a local path today and the linked skill is missing. Bug?**

No, this is how Claude Code treats that install type. For a plugin installed from a local path, or from a `command` source whose `mode` is left at its default of `copy`, Claude Code keeps a symlink only when the target resolves inside the plugin's own directory. Every other link is skipped, and that includes a link to a neighbouring plugin in the same marketplace. The behaviour you're used to, where Claude Code copies a sibling's content into the cache in place of the link, doesn't extend to these two cases. If the plugin has to work from a local path, keep the files it depends on within its own folder.